**`bridge.claudeusercontent.com` and `*.frame.claudeusercontent.com`**

`bridge.claudeusercontent.com` carries the WebSocket bridge for the Claude in Chrome extension. `*.frame.claudeusercontent.com` serves artifact content reads: Claude Code's CLI fetches an artifact's files from it when Claude opens that artifact. The artifact host is required only when the Artifact tool is available for the account. Either the `"enableArtifact": false` setting or the variable below turns the tool off and removes the requirement.

```bash
export CLAUDE_CODE_DISABLE_ARTIFACT=1
```